A thinking counter that drops from 300 to 90 during a Claude API stream is probably overwriting its value when it should be adding. Each figure covers only the reasoning since the last estimate, so the approximate total after those two events is 390. The counter also has to skip `null`, which marks an event without an estimate. These figures come from the `estimated_tokens` field of `thinking_delta` events, a beta feature enabled with the `thinking-token-count-2026-05-13` header.